Procurement at a bus-tour operator has sent the developer of its itinerary chatbot a form: how many units must be bought up front, and what minimum is the company committing to?

For Claude Platform on AWS, neither question applies to Claude Consumption Units (CCUs). A CCU is the unit in which usage is denominated. It is not a prepaid credit, so there is no CCU balance to load or draw down and no CCU commitment. Billing runs through AWS Marketplace: usage is metered hourly and invoiced monthly in arrears, meaning after it has happened, on the company's AWS bill. The developer can tell procurement to expect the charge on that bill rather than raising a purchase in advance.